Seeing who works at a company and what roles it is hiring for are two of the uses described for a company research plugin in the Claude marketplace, and six of its tools are named for people or jobs. On the people side are `FindPeople`, `EnrichPerson` and `FindRelatedPeopleToPerson`. On the jobs side are `FindJobs`, `GetJobDescription` and `FindRelatedPeopleToJob`. The plugin that provides them is Sumble.